**My prototype on the Claude API has nothing that scores answer quality. I assume latency help is blocked until I build that?**

Much of it is available now. `/claude-api latency-optimize` can profile where the time goes, list options and propose diffs with no eval at all. What you lose is the ability to claim results. No change is safe unchecked, caching and streaming included, so none is called a win, and no seconds are quoted as a gain unless they were measured. Timings taken without an eval carry the label "quality not checked". The subcommand points out the missing eval once and offers `/claude-api build-eval`, which builds one. If you accept, it continues with that in the same session.